**How do I guess method names in the Anthropic Rust SDK? I know the Claude API field I want but not how to set it.**

For optional fields there is a simple rule: the setter has the same name as the field. The system prompt field is `system`, so you write:

```rust
let params = params.system("Be brief.");
```

Required fields work differently. A type with several of them offers `builder()` to start and `build()` to finish. Don't try to fill the fields in directly with a struct literal such as `SomeType { field: value }`, since struct literals don't compile for this SDK's types. The SDK is in beta, so check names again after a minor release like 0.1 to 0.2.